**Is Claude's file creation still a preview, or did it ever become generally available?**

It became generally available. Anthropic added an update dated October 21, 2025 to its file creation announcement, stating that the feature, which lets Claude create and edit Excel spreadsheets, documents, PowerPoint decks and PDFs, was generally available for paid plans. The same update said the release came with network and egress controls. At its September 9, 2025 launch, the feature had been a preview limited to Max, Team and Enterprise users.